**We have both an `availableModels` list and models disabled in the claude.ai admin console. Which wins in Claude Code? Also, some of our developers are on Amazon Bedrock.**

Neither replaces the other. Claude Code lets a member select a model only if the `availableModels` setting permits it and the Claude Enterprise organization restriction doesn't block it, so failing either check rules it out.

Your Bedrock developers are covered by `availableModels` alone. Organization restrictions from the admin console reach only sessions on the Anthropic API and LLM gateway deployments. For sessions that use a gateway credential, company sign-in, or any other provider, `availableModels` is the control to use. Add `enforceAvailableModels` in managed settings to extend that list to the Default option.